**Q: People on my team who just started with Claude Code ask it for whole features and then get annoyed at what comes back. How do we fix that?**

Anthropic's article "How to scale agentic coding across your engineering organization" lists this among common adoption challenges: new users sometimes give agentic tools overly broad tasks without sufficient context, which leads to frustrating results. It recommends test-driven development for structure and clear success criteria. First write tests that define success, covering required functionality, edge cases and error handling. Then implement incrementally, with just enough code to make one test pass at a time. For authentication, the article suggests you might begin with basic login validation, then add password hashing, then session management.